**Questions a buyer asks, and where `/vendor-review` answers them**

This guide matches procurement questions to parts of the `/vendor-review` skill in the Operations plugin of Anthropic's knowledge-work-plugins repository.

**Is the license fee the whole cost?** The skill's cost analysis measures total cost of ownership rather than license fees alone. It counts implementation and migration, training and onboarding, ongoing support and maintenance, and exit costs such as data migration and contract termination.

**What could go wrong with this vendor?** The risk assessment looks at whether the vendor is financially stable, at its security and compliance posture, and at business continuity and disaster recovery. It also covers contract lock-in and exit terms, and concentration risk, the skill's term for depending on a single vendor.

**Which risks matter most?** In the output template, each risk occupies a table row with a likelihood rating and an impact rating, both High, Med or Low. A fourth column holds the mitigation for that risk.

**How does this vendor stack up against another?** A request such as "Compare Vendor A vs Vendor B" gets a side-by-side analysis. The skill tells Claude to build a matrix spanning pricing, features, integrations, security, support, contract terms and references.

**Has the company reviewed this vendor before, and what rules apply?** This depends on a connector. If a knowledge base is connected, the skill searches it for existing vendor evaluations, contracts and performance reviews, and it pulls procurement policies and approval thresholds.